**Can I commit `prependPlugins` to our repo's settings so everyone on the project gets our mod first?**

That won't work. Claude Code ignores both `prependPlugins` and `appendPlugins`, the keys that place a mod before or after users' mods, in a repository's settings file. Set them in managed settings.

Even there, Claude Code skips any id whose plugin doesn't meet the conditions for an organization's mod. A mod in a local directory qualifies only when managed `enabledPlugins` sets it to `true`, managed settings name its marketplace as a directory by absolute path, and the marketplace lists the plugin by relative path. On v2.1.324 or later, a mod from a remote marketplace qualifies when managed settings enable it, declare the marketplace in `extraKnownMarketplaces`, and list its id in one of the two keys.